`MessageCreateParams.Thinking` is the property that carries thinking configuration in the Anthropic C# SDK, and an unset value means different things on different models:

| Model | `Thinking` left unset |
|---|---|
| Claude Opus 4.7, Opus 4.8 | no thinking |
| Claude Opus 5 | adaptive thinking, on by default |
| Claude Opus 5.5, Opus 5.6, Sonnet 5.6 | thinking is always on |

Adaptive thinking lets the model decide when and how much to think. For Opus 5, Opus 5.5, Opus 5.6 and Sonnet 5.6, sending `ThinkingConfigAdaptive` is equivalent to leaving the property out.